**Lab exercise: ten minutes with a live Managed Agents transcript**

In this exercise you use the `ant` CLI to watch a Claude Managed Agents session and then talk to it. You need `ant` 1.32.0 or later and a session that already exists in your own workspace.

1. **Find the ID.** Run `ant beta:sessions list` and copy a session ID. The response returned when the session was created contains the same ID, and so does the Claude Console.

2. **Attach.** Substitute your ID in this command:

   ```bash
   ant beta:sessions connect sesn_011CZkZAtmR3yMPDzynEDxu7
   ```

   The CLI loads the transcript so far and keeps following it while the agent works. The same view lets you intervene by sending a message, interrupting the agent, or allowing or denying a tool call that awaits approval.

3. **Read the screen.** Note which of three states the status bar reports: running, idle, or waiting for your approval. Then pick a tool call in the transcript and record its duration and its outcome, both of which are displayed.

4. **Look back.** Press Page Up to read earlier activity and Page Down to move forward. Scrolling up pauses following, so press End when you want the view to track new activity again.

5. **Write two lines.** Type a sentence, press Alt+Enter or Ctrl+J to start a new line, and type another. Pressing Enter sends the input as a `user.message` event.

Step 5 is not possible with a session that is `terminated` or deleted, because the view of such a session is read-only. Pick a different session for that step.